Product copy for a dental-supply distributor comes from a Java class with two typed spots: a field that remembers the submitted job and a handler that reads each finished item. The team is about to enable a beta feature and wants to know which declarations to touch.

The job runs on the Message Batches API, which processes Messages API requests asynchronously. A batch that needs a beta goes through `client.beta().messages().batches()` in the Claude Java SDK, and on that path the result classes gain a `Beta` prefix:

| `client.messages().batches()` | `client.beta().messages().batches()` |
|---|---|
| `MessageBatch` | `BetaMessageBatch` |
| `MessageBatchIndividualResponse` | `BetaMessageBatchIndividualResponse` |

The field therefore becomes a `BetaMessageBatch`, and the handler accepts a `BetaMessageBatchIndividualResponse`. The renaming stops at results. `BatchCreateParams` and `BatchResultsParams` keep their names and are imported from `com.anthropic.models.beta.messages.batches` instead.